**`io.modelcontextprotocol/subscriptionId` in tool change notifications**

`io.modelcontextprotocol/subscriptionId` is a key in the `_meta` object of a notification's `params`. In the Model Context Protocol (MCP) specification 2026-07-28, a `notifications/tools/list_changed` notification, which a server sends when its available tools change, uses this key to carry the identifier of the subscription it belongs to. The following notification is for the subscription `listen-1`:

```json
{
  "jsonrpc": "2.0",
  "method": "notifications/tools/list_changed",
  "params": {
    "_meta": {
      "io.modelcontextprotocol/subscriptionId": "listen-1"
    }
  }
}
```